**Does an asterisk open the whole warehouse?**

Reviewing a change request, Malik, the infrastructure lead at a grocery cooperative, sees a perimeter rule for Claude with its source set to `*`. He suspects that it exposes every table in the project and holds off on approving it.

The rule is narrower than that. It is the VPC Service Controls ingress rule for the BigQuery connector in Claude Tag, the product behind `@Claude` mentions in channels. It lets requests authenticated as the service account created for Claude cross the perimeter, and only to reach BigQuery in the project that the rule names. It gives the service account no access to data. The dataset roles, meaning **BigQuery Data Viewer** (`roles/bigquery.dataViewer`) on specific datasets, still decide what Claude can read, so those grants should stay narrow. The perimeter won't stop a leaked key for that account.